**Q: In the Claude Dashboards beta, everything reloaded each time I opened a dashboard. I heard Claude Data fixed that. True? And can I undo someone's bad edit?**

That's true. Previously, every dashboard reloaded on every load. With Claude Data, the name Anthropic gave Claude Dashboards when it became generally available on November 10, 2026, dashboards support caching for faster loading. Refresh cadences can be set on a per-dashboard basis. Undoing an edit is covered by tracked changes, which Claude Data now has: you can see who has made edits and roll back to a specific version if you need to.